Self-hosting the sandbox in Claude Managed Agents (beta) determines where an agent's tools run and who secures them, but it leaves two properties of the service as they are. The compliance coverage of Managed Agents is the same as with a cloud environment, and so is the length of time that Managed Agents keeps session history. Base the decision on where the tools must run, since neither property moves with it.